**Q: How can I tell where a citation came from in the employment-legal worker-classification skill's output?**

Each one should carry a source tag. The skill in Anthropic's employment-legal plugin tells Claude to tag every classification test, statute, regulation or case it cites:

- `[Westlaw]`, `[CourtListener]` or the MCP tool name for citations retrieved from a legal research connector
- `[web search — verify]` for web-search citations
- `[model knowledge — verify]` for citations recalled from training data
- `[user provided]` for citations the attorney supplied

Citations tagged `verify` carry higher fabrication risk and should be checked first. Claude is instructed never to strip or collapse the tags.